Anthropic calls one check the "key test" for a clear prompt, and it needs no tooling. Hand the prompt to a colleague who has minimal context on the task and ask that person to follow it. The colleague's reaction predicts the model's: if they would be confused, Claude will be too. The test belongs to the "Be clear and direct" principle, which applies to current Claude models, including Claude 4.6 and later models and Claude Haiku 4.5.